**Q: What does the write-up look like when the commercial-legal plugin clears an NDA as GREEN?**

In the nda-review skill of Anthropic's commercial-legal plugin (claude-for-legal repository), the GREEN output is labeled "GREEN — route to signature". Its executive summary reads: "No red flags identified under the playbook. Route for signature per standard process."

A table follows, with one row for each playbook check:

```markdown
| Check | Status | Playbook reference |
|---|---|---|
| [Each playbook check] | [pass/fail] | [`~/.claude/plugins/config/claude-for-legal/commercial-legal/CLAUDE.md` section] |
```

The next step is one of two options: submit the NDA to the standard NDA workflow in the team's CLM, its contract management system, or send it for signature to the approver named in the plugin's CLAUDE.md config.